A growth manager at a software startup faces a job with several stages: look for openings in paid search, study what competitors advertise, plan campaigns for Google and Microsoft, and examine how the current ads are doing. He would like one helper in Claude for the whole sequence, provided that it cannot change anything without his say.

Alongside its skills and commands, the Adspirer Search Ads plugin includes an agent named `adspirer-search-advertising-agent`. It researches paid-search opportunities and competitor ads, plans Google and Microsoft campaigns, and analyzes connected search advertising. Its description points to multi-step search advertising work as the intended use. Changes require explicit approval. Because the analysis applies to connected advertising, the manager first links his accounts, which the plugin's `/setup` command does.